**`limited` and `unrestricted` networking**

`limited` is a networking type for a managed agent environment on Claude Platform, the object that defines the agent's sandbox. Under `limited`, both the sandbox and the web tools reach only the hosts listed in `allowed_hosts`. A task that needs no network lists none, as in this Python config passed to `client.beta.environments.create`:

```python
config={
    "type": "cloud",
    "networking": {"type": "limited"},
}
```

The other option, `unrestricted`, should be used only when the agent must reach sites that you can't list in advance.